**We're opening a second Claude workspace for a new team. Will our existing federated jobs be able to act there?**

Only if their service account is a member of that workspace. With Workload Identity Federation (WIF) on Claude Platform, a federated token acts as a service account (an `svac_` identity), and that account must belong to a workspace before its tokens can act in it. Every service account is implicitly a member of the organization's default workspace, so nothing has to be added there. Any other workspace, including your new one, needs an explicit membership.

Manage those memberships through the Admin API at `/v1/organizations/service_accounts/{service_account_id}/workspaces`, using an OAuth token with the `org:admin` scope. That subresource supports `GET`, `POST`, and `DELETE`, and `DELETE` adds `/{workspace_id}` to the path.